**Avoiding duplicate entries in a mirrored transcript**

Duplicate transcript entries can reach external session storage when a batch is rejected after some of its entries were already written, and the Claude Agent SDK then sends that batch again. The adapter is the place to handle this. Compare each incoming entry's identifier with what is already saved and drop the repeats. Some entries carry no identifier, and all of those must be retained. In practice, the `append()` method of your `SessionStore` deduplicates by `entry.uuid` and writes any entry lacking a `uuid`.